**Platform brief: memory stores on Claude Models on Google Cloud (Anthropic managed)**

An agent built with Claude Managed Agents on this platform can use memory stores, currently in beta, to retain things like project conventions and prior mistakes across sessions. Four points shape the integration.

*The header.* Memory store calls need the beta header `agent-memory-2026-07-22`. The Claude API and Claude Platform on AWS require the same value. Code ported from Amazon Bedrock has to change, because Bedrock store requests use `managed-agents-2026-04-01` and not this header.

*The combination to avoid.* A store call that carries `managed-agents-2026-04-01` together with `agent-memory-2026-07-22` gets a 400 error, as it does on the Claude API and Claude Platform on AWS. If the application sets beta headers explicitly, a store call such as this Python SDK listing should go out with `agent-memory-2026-07-22` and without `managed-agents-2026-04-01`:

```python
for memory_store in client.beta.memory_stores.list(include_archived=True):
    print(memory_store.id, memory_store.name, memory_store.archived_at)
```

Session endpoints, including attaching a store to a session, still use `managed-agents-2026-04-01`.

*The environment.* Memory stores aren't supported here for sessions on self-hosted environments. Moving to Claude Platform on AWS doesn't lift the restriction, since self-hosted sessions on that platform can't attach a store.

*HIPAA.* Memory stores are not HIPAA eligible. That status applies to every Managed Agents sub-feature.